**I need to explain to our partners what we'd get from bringing Claude into fund finance and treasury. What results does Anthropic point to?**

Anthropic's guide "The AI investment firm" states three outcomes for fund finance and treasury. The close takes less time. The team can run shadow calculations every period; the guide's example is the firm's own calculation of net asset value (NAV), checked against the fund administrator's. Auditors can trace each figure to its source. These are the guide's claims about a set of use cases that includes preparing the month-end close, checking the administrator's NAV, recalculating fees, carry, and waterfalls, and supporting treasury work and regulatory filings.